Tool execution splits into two cases once a Messages API loop is migrated. Previously your code handled every tool the same way: find each `tool_use` content block, run the tool, and loop back with a `tool_result` message. In Claude Managed Agents (beta), a built-in tool executes inside the sandbox with no action from you. A custom tool is still yours to handle, and the signal to do so is an `agent.custom_tool_use` event.